The `content` list of a user message carries both parts of a Claude API citation request in Anthropic's plain text and PDF examples. A `document` block with citations enabled comes first, and a `text` block with the question follows it. With the Python SDK and Claude Opus model `claude-opus-5-6`:

```python
client = anthropic.Anthropic()

response = client.messages.create(
    model="claude-opus-5-6",
    max_tokens=1024,
    messages=[
        {
            "role": "user",
            "content": [
                {
                    "type": "document",
                    "source": {
                        "type": "text",
                        "media_type": "text/plain",
                        "data": "Plain text content...",
                    },
                    "citations": {"enabled": True},
                },
                {"type": "text", "text": "Summarize this document."},
            ],
        }
    ],
)
```

A PDF request keeps this layout and uses a PDF `source`.